Priority Tier, a legacy Claude API service tier tied to an existing capacity commitment, is assigned request by request. While handling a request, Anthropic looks at whether the organization has sufficient Priority Tier capacity in input tokens per minute and in output tokens per minute. Where that capacity is insufficient, the request proceeds at standard tier, the default tier with best-effort availability.